`GET /api/health` and `GET /api/pipeline/status` are the two quick probes in the RTMS 5-Minute Preflight Runbook of the partner-built Zoom plugin in anthropics/knowledge-work-plugins. The first should show that the service is alive, and the second should show the expected active session count of the Zoom RTMS pipeline. The runbook supplies copy/paste commands for both:

```bash
curl -sS "$RTMS_BASE_URL/api/health"
curl -sS "$RTMS_BASE_URL/api/pipeline/status"
```

The expected result is healthy service JSON and correct active pipeline visibility.